The vendor-check skill in Anthropic's Legal Productivity Plugin gives Claude a workflow of six steps for reporting on a vendor's agreements. Step 1 identifies the vendor, and step 2 searches the connected systems. Step 3 compiles the status of each agreement, and step 4 is a gap analysis. Step 5 generates the report, and step 6 handles missing sources, meaning key systems that are not connected.